**Q: What counts as "content" for the byte limit on Claude API telemetry spans? Just the prompt?**

It covers more than the prompt. For the `traces.max_content_bytes` setting on a telemetry destination in the Claude API (beta), content has two parts: model prompts and responses, and tool inputs and outputs. A long tool output therefore counts as content in the same way that a long prompt or a long model response does.

The setting gives the most bytes of such content that one exported span can contain, and the API shortens longer content to that size before delivery. It applies once the destination's `traces.content_mode` is `content`.